**Four geometry paths compared: the design step of rfq-to-quote**

Step 7 of `rfq-to-quote`, a skill in Anthropic's Claude for Manufacturing plugin, is the design step. For each line of a request for quote, the skill instructs Claude to build an internal estimating model in a new Autodesk Fusion document. How it does so depends on the line's geometry path.

| Path | Starting material | What is done | Limit |
|---|---|---|---|
| C2 | The drawing | The model is built from the drawing | None specific to the path |
| B | A different prior part's model | Open it, apply the drawing's changes, save as a new document | The prior model is never overwritten; falls back to C2 when that model is unavailable |
| A | Text specs | Build from the text, every dimension marked `from_text` | A ROM (rough order of magnitude) only, never a firm quote |
| C1 | A STEP file | Import it and read it; nothing is generated | The import is unverified |

Several rules apply across the step. Claude is told to read `reference/design-step.md` before making the first CAD call. Every feature cites its source, and a document-integrity check runs both before and after. The output is a geometry estimate that follows `shared/contracts/geometry-estimate.md` and carries this status:

```
approval.status: draft
```

How much weight the model carries has been settled one step earlier. Step 6, which retrieves cost history, routings and operation actuals, is placed ahead of the design step on purpose. If it turns up a current-revision routing or trustworthy actuals, the model serves to cross-check the quote and is not its basis.